**We have new associates joining the contracts team soon. Can the NDA standards guide we built for our Claude Project help train them, or is it only useful to Claude?**

It can serve people too. Ask Claude to turn the standards guide from your legal review Project into a training document for new associates. Request that it explain your review philosophy, walk through the workflow and include annotated examples, such as 3-4 showing how your team would handle common issues. You can also tell Claude to make it something associates can reference during their first few weeks. The review approach you systematized for the Project becomes onboarding material.